An engineering director sees releases waiting on people to review changes, check designs, and test builds. He wants to know whether anyone has put AI to work on those steps as well as on writing code. Canto has, according to its CEO, Wain Kellum. Anthropic interviewed Kellum for its "Voice of the CEO" series about how the digital asset management company uses its own agents on Claude. Asked how he knew the effort was working, Kellum said: "Agents are also working on code reviews, UX, and QA tasks, which increases our velocity." That names three areas: code reviews, user experience (UX) work, and quality assurance (QA). The velocity gain is Kellum's claim, and he attached no number to it. He listed this work next to the agents' handling of half of Canto's support tickets.